Wen finished several Claude Academy courses for her professional-development review and asked Claude, in a chat with Academy access turned on, to list the badges she had earned. Claude could describe the courses but had nothing about her own record.

Her record is simply out of the connector's reach. The Claude Academy connector, which lets Claude search and read Anthropic's free learning site, reads only public learning content. It has no account or sign-in and doesn't know who is using it, so progress and completion badges never come through it.

To see how far she has come and which badges she holds, Wen signs in at academy.claude.com. The connector remains useful for the public side, such as pulling up a course's summary and objectives to describe what she studied.